Viktor's build agent runs commands that print pages of noisy progress lines. He already had a hook that rewrote results from MCP (Model Context Protocol) tools through `updatedMCPToolOutput`, and he wants the same trimming for every other tool.

The field for this in the Claude Agent SDK for TypeScript is `updatedToolOutput`. Version 0.2.121 added it to `PostToolUseHookSpecificOutput`, the type for the hook-specific output of hooks that run after a tool is used. It replaces tool output on all tools, MCP or otherwise.

The same release deprecated `updatedMCPToolOutput`. On 0.2.121 or later, Viktor changes his hook to put the trimmed result in `updatedToolOutput` and stops setting the older field. One hook can then handle both his MCP tools and the tools that run his build commands.